**Q: Our pods already receive signed identity tokens from Kubernetes. Can they start calling Claude with those today, or is there setup on Anthropic's side?**

There is setup first. Workload Identity Federation, which trades a provider's JWT for a short-lived Anthropic access token, needs three resources configured in the Claude Console before any workload can federate:

- A **federation issuer** (`fdis_...`) registers the provider that signs the JWTs, here your cluster.
- A **federation rule** (`fdrl_...`) describes what the JWT's claims must look like and binds the issuer to a service account.
- A **service account** (`svac_...`) is the identity that the resulting token acts as.

Read together, they say: tokens signed by issuer X, with claims that look like Y, may act as service account Z.